A purchasing manager is invited to an engineering review where the team will defend its choice of gearbox housing. She wants to know what kind of document she will be reading and how the winner was picked.

She will be reading a trade study. The `trade-study-report` skill in the Claude for Manufacturing plugin defines it as the formal way an engineering team chooses between design options, and it names five parts. First come the criteria that matter. Each criterion gets a weight for how much it matters. Every option is then scored against each criterion. A weighted total ranks the options. Finally, a memo defends the pick in review.

With that outline she knows where to look. If cost concerns her, she can find cost among the criteria, check its weight, and see how each housing scored on it.